**Resuming a Claude Code session after changing folders**

A script may start a conversation with `claude -p`, Claude Code's non-interactive mode, in one folder and then move to another before sending its follow-up. There is no need to change back first. As long as both commands run on the same machine, Claude Code can locate the session by ID in any project there. The follow-up needs the session ID passed to `--resume`, as in `claude -p "Continue that review" --resume "$session_id"`, where the variable holds the saved ID.